A reference can carry a real DOI and still be fabricated, because the title written beside it is invented. Simple identifier resolution cannot catch this combination, which is why the Scholar Sidekick plugin has a separate `verifyCitation` tool that checks the title against the resolved record. Scholar Sidekick's listing in the Claude marketplace identifies real DOI plus invented title as the dominant fabrication pattern documented by Topaz et al. (Lancet 2026).